Designing a stacked bar chart, a developer at a patent-drawing search tool needs to know how many segments each Claude model's bar will have before picking colors.

The answer is eight. The cost endpoint of the Usage and Cost Analytics API (beta) can split each model's spend by `cost_type`, the kind of charge, and `token_type`, the kind of token:

```python
import anthropic

client = anthropic.Anthropic()

rows = client.beta.organization.analytics.cost.list(
    starting_at="2026-09-01T00:00:00Z",
    ending_at="2026-10-01T00:00:00Z",
    group_by=["model", "cost_type", "token_type"],
)

for row in rows:
    print(row.group.model, row.group.cost_type, row.group.token_type, row.cost.amount)
```

For every model, this Python call returns five rows whose `cost_type` is `tokens`, one per token type, such as `cache_read_input_tokens`. Three more rows follow the other cost types: `web_search`, `code_execution`, and `session_usage`. Segment heights come from `row.cost.amount`, a decimal string in cents. With this grouping, `requests` is `null` on all rows.